No code should be written for a new eval of a Claude app until it is clear what is already on hand. If a team owns a scoring function but lacks both cases and a script to run the app over inputs, the scoring function stays and just those two gaps are filled. Even an informal spreadsheet counts as existing test cases. Announcing the split between reused and new parts up front is part of how `/claude-api build-eval` applies its rule of using whatever exists and building only what is missing.